**Q: Orchestrator-pattern cookbook: which SDK version, beta, and models?**

The Claude Cookbook notebook for Claude Managed Agents (July 2, 2026) installs the Python SDK with `%pip install -qU "anthropic>=2.0.0" python-dotenv` and uses the beta `managed-agents-2026-04-01`, passed as `betas=BETAS` to `client.beta.agents.create`. The orchestrator, which plans and synthesizes, defaults to `claude-fable-5-1`. The workers, which read the web, default to `claude-sonnet-5-5`. Environment variables can override both defaults, and `COOKBOOK_COORDINATOR_MODEL` is the older name for the orchestrator setting.

```python
import os
import anthropic

BETAS = ["managed-agents-2026-04-01"]
ORCHESTRATOR_MODEL = os.environ.get("COOKBOOK_ORCHESTRATOR_MODEL") or os.environ.get(
    "COOKBOOK_COORDINATOR_MODEL", "claude-fable-5-1"
)
WORKER_MODEL = os.environ.get("COOKBOOK_WORKER_MODEL", "claude-sonnet-5-5")
client = anthropic.Anthropic()
```